Restricted Claude API calls from a `limited` Claude Managed Agents sandbox that fail with 403 fall into groups. Vault and vault credential requests have their own messages, and so do memory store, memory and memory version requests. The remaining restricted calls in the 403 group return this text:

```text
Access restricted by network policy. Contact IT Administrator.
```

Running the call outside the sandbox fixes the error. The beta header for Managed Agents is `managed-agents-2026-04-01`.